`docker compose exec sandbox cma-clean-workspaces now` permanently deletes the volumes of sessions that are archived or past the idle limit in self-hosted Claude Managed Agents on Docker Compose. Use it when disk space is low. Beforehand, copy the files you need, archive finished sessions from your API client, and export `COMPOSE_PROJECT_NAME` if the stack has a custom project name. Run it from the directory containing `docker-compose.yml`. Pruning Docker volumes is not a substitute, because pruning can delete files that belong to live sessions.

```bash
docker compose exec sandbox cma-clean-workspaces now
```